After a week of changes, a car-repair diagnostic assistant on Claude Fable 5.2 no longer removes old engine photos when a size cap is hit. The team's unit tests pass, but nobody has confirmed that the API now accepts the earlier reasoning.

Claude Fable 5.2 has preserved thinking, so a `thinking` block stays valid only while the system prompt, tools and messages before it come back unchanged. For a project with an eval, the confirmation is Arm 3 of the three-arm protocol.

Arm 3 is the harness after the migration fixes have been applied, run again with `drop_block` set. With that setting, any remaining edit drops the reasoning after it rather than failing the request. The team uses the same frozen diagnostic conversations as Arm 1 (the existing score) and Arm 2 (the unfixed harness with `drop_block`), then checks `input_transformations` for leftover `prefix_binding_mismatch` entries.